Lukka Prediction Markets Data MCP, a connector in the Claude marketplace that normalizes prediction market data across venues including Kalshi and Polymarket, has a way to surface related markets. It uses embedding-based similarity for this, and the markets it brings up are those on the same underlying question.